**I found `org_magic_link_second_factor_toggled` in our Compliance API logs with `enabled: true`. That's the old value, meaning someone switched it off, right?**

No, it's the reverse. The boolean `enabled` describes the state after the change. In the feed from `GET /v1/compliance/activities`, this activity type marks a toggle of the organization's magic link second factor. A value of `true` means that members who sign in through SSO now also have to complete a magic link as a second step. Had the requirement been switched off, the record would show `enabled: false`. The `actor` field on the same record identifies who made the change.